**After a failed `bubblewrap` check: causes that can be fixed**

A nonzero exit status from the following check means that `bubblewrap`, a package needed by the Claude Desktop Code session sandbox on Linux, did not start:

```bash
bwrap --unshare-user --unshare-net --dev-bind / / /bin/true
echo $?
```

The failure isn't always permanent, since two of its causes can be removed before another attempt. One is a machine that disallows user namespaces, as when `user.max_user_namespaces` holds the value `0`. The other appears on Ubuntu 24.04 and later, and its name is AppArmor.